**Our internal tool lets analysts type a model name, and we've always relied on the analytics API to reject bad input. Does that still hold on `/analytics/usage`?**

It doesn't. The legacy Claude Enterprise usage and cost reports answer an unrecognized `models[]` name with a 400 error, which is what your tool has been surfacing. The Usage and Cost Analytics API (beta; `/v1/organizations/analytics/usage` and `/v1/organizations/analytics/cost`) raises no error for it: the unknown name simply matches nothing. An analyst with a typo would see no rows for that name and could mistake it for a model nobody used. Validate names on your side, for instance by running a request with `group_by[]=model` and offering the returned values as choices.